**Worked example: shipping a new Claude Gateway version on Cloud Run**

A team runs Claude Gateway from the Terraform module in `examples/gateway/gcp/terraform` of the anthropics/claude-code repository. As the module's README recommends for teams, they keep state in a remote backend, where it is shared, locked and out of git:

```hcl
# backend.tf
terraform {
  backend "gcs" {
    bucket = "<your-tf-state-bucket>"
    prefix = "claude-gateway/cloudrun"
  }
}
```

**First attempt.** An engineer builds a newer gateway image, pushes it under the tag already in use, and runs `terraform apply`. No new revision rolls out. Cloud Run resolves an image tag to a digest only when a revision is created, and the `image` attribute in Terraform has not changed, so no new revision is made.

**Second attempt.** The module does not build the image, so the engineer reruns the docker build and push, this time under a new tag. Here `VERSION` holds the new Claude Code release version, whose linux-x64 binary has been downloaded to `../claude` and checked against its sha256:

```bash
docker build --platform=linux/amd64 --provenance=false \
  -f ../Dockerfile -t "us-east5-docker.pkg.dev/<project>/claude-gateway/gateway:${VERSION}" ..
docker push "us-east5-docker.pkg.dev/<project>/claude-gateway/gateway:${VERSION}"
```

Next, the engineer bumps `image_tag` in `terraform.tfvars` to the new tag and applies:

```bash
terraform apply
```

Both steps are required to ship a version: a build and push under a new tag, and a bumped `image_tag`. A bare re-apply under an unchanged tag leaves the existing revision in place.